Customers of an online garden shop ask its Claude-powered helper what a bag of compost costs right now, whether it's in stock, and whether today's weather suits planting. A prompt about gardening answers none of these.

Current prices, today's weather and the contents of a database are fresh or external data. Anything outside Claude's training data, or specific to the developer's system, needs a tool to fetch it. Tool use in the Claude API provides that path.

For price and stock, the developer defines a tool over the shop's database. Claude emits a `tool_use` block with arguments, the shop's code runs the query, and the rows return in a `tool_result` block. For information on the public web, the developer can enable `web_search` or `web_fetch`, which Anthropic runs on its own servers.